The `state` field of a Claude API telemetry destination reports the current state of that OpenTelemetry export target. It matters because the API can disable a destination, and a workspace's spans go to enabled destinations that cover it. The field appears in the response of the beta endpoint `GET /v1/organizations/telemetry_destinations/{destination_id}`. An enabled destination shows:

```json
"state": {
  "type": "enabled"
}
```